**Scope syntax for Sign in with Claude: commas, list, or spaces?**

*I need the user's email address, maybe their name later.*

Use spaces, in a single `scope` value. `openid email` requests the user's identity and email address. Adding `profile` gets you the name as well:

```python
from urllib.parse import urlencode

urlencode({"scope": "openid email"})          # identity and email address
urlencode({"scope": "openid email profile"})  # plus the user's name
```

With `openid email`, the approval page that the user sees lists two items, **Confirm your identity** and **Share your email address**. The page doesn't ask for an organization for these scopes. The `scope` parameter belongs in the query string of the redirect to `https://auth.claude.com/oauth/authorize`. Sign in with Claude is a beta service, so its behavior can change.